Even with all of its background runs ended, a session in self-hosted Claude Managed Agents can become busy again, since its agent can still launch a fresh dynamic workflow run (beta). A workflow run executes a script the agent wrote to start many agents. Preventing a new one takes two more actions after the runs are ended. Save the files you want to keep first, and then archive the session.